**Q: I've written plenty of tool loops. How does a PTC loop decide between stopping and running tools, and how does it count tokens?**

It branches on `response.stop_reason`. The Python agent in the Claude Cookbook tutorial on Programmatic Tool Calling (PTC), dated November 24, 2025, handles each response from `client.beta.messages.create` like this. PTC is the Claude API feature where Claude's code calls tools in the code execution environment.

```python
total_tokens += response.usage.input_tokens + response.usage.output_tokens

if response.stop_reason == "end_turn":
    final_response = next(
        (block.text for block in response.content if isinstance(block, BetaTextBlock)),
        None,
    )

if response.stop_reason == "tool_use":
    messages.append({"role": "assistant", "content": response.content})
```

On `"end_turn"`, the function returns `final_response`, the text of the first `BetaTextBlock`. On `"tool_use"`, it appends the assistant's content to `messages` first and then processes the tool calls. Token use is the running sum of input and output tokens.